A maintainer of a self-hosted wiki suspects that strangers can reach parts of her application that a fresh install never uses. She wants those parts shut off without upsetting anyone who runs the defaults.

Anthropic's Claude Security plugin for Claude Code covers this in Default Attack Surface Reduction, stage 1 of the pipeline in its attack-surface-analysis skill. The instructions are in the file `default-attack-surface-reduction.md` in the `anthropics/claude-plugins-official` repository. They give Claude five jobs:

1. Find code that is reachable in the default configuration but unused by any default functionality.
2. Prove that reachability with a code trace.
3. Gate the code with zero change to default behavior.
4. Write a regression suite that tests the gates.
5. Measure the reduction.

A gate here is a change that puts the unused code out of an attacker's reach.